**Porting an EFS bucket registration out of Python**

Capitalization changes when the Claude Platform call that registers a customer's Enterprise Frontier Safeguards (EFS) bucket moves to another SDK. In Go and C#, write `UserProfileID` and `ProviderConfig`. In PHP, the names are `userProfileID` and `providerConfig`. Java shares `providerConfig` with PHP but ends the other name in a lowercase letter: `userProfileId`. These are the fields that the Python SDK calls `user_profile_id` and `provider_config` in the external storage create call.